# Change request: route model calls through our own gateway

**System:** self-hosted Claude Managed Agents server

**Proposal.** The server currently sends model calls straight to the Claude API. We propose sending them to our model gateway under our own model ID. Only a self-hosted server offers this choice of inference provider, with three options: the Claude API, a cloud provider, or our own model gateway.

**Impact 1: images and documents by URL.** Today a `url` source in a user message loads, because the server calls the Claude API with no gateway. After the change, the model gets only the URL. Clients that send links must switch to `base64`, or to `text` for documents, before the cutover.

**Impact 2: async tools.** On a self-hosted server, an agent with async tools makes each call itself instead of writing a script. With a model gateway, sessions have to be created without async tools, so session creation code needs an update.

**Impact 3: session budgets.** Budgets are counted with the server's prices, which default to Anthropic's list prices as of our release. A budget with our own model ID requires us to set our own prices. Setting prices is also the way to make a budget count running time, so both needs can be handled in one step. Budget amounts are in cents: "500" is $5.

**Alternative considered.** Amazon Bedrock in AWS GovCloud would leave impacts 1 and 2 in place. Sessions there should also be created without async tools, and a `url` source wouldn't load because the server wouldn't be calling the Claude API.